**Code review: a Go launcher for per-session sandboxes**

*Context.* The pull request adds a Go service for a `self_hosted` environment in Claude Managed Agents (beta). It uses `environments.NewWorkPoller()` to claim work items from the queue, starts one sandbox per item with `ant beta:worker run` as the entrypoint, and continues to the next item. It is meant to run as a batch job that exits once the backlog is cleared.

**Comment 1: `AutoStop` is left unset.** The default is true, so the poller posts a stop signal for each item when the loop body is done with it. In this service the body is done right after the launch. Please set `AutoStop` to `param.NewOpt(false)`. The duty to post the stop then passes to the worker in the sandbox, and `ant beta:worker run` posts it when the session's work ends. If we later replace the entrypoint with our own binary, `EnvironmentWorker`'s `HandleItem()` does the same.

**Comment 2: the job has no exit condition.** Enable `Drain`, which makes the poller quit polling when the queue is empty instead of waiting for more work.

**Comment 3: `BlockMs` is 5000.** The accepted range is 1 to 999 milliseconds. Removing the setting gives the default 999ms long-poll, and the helper polls again by itself, so a longer wait is unnecessary. If the intent was an immediate check with no blocking, pass `param.Null[int64]()`.

**Comment 4: consider `ReclaimOlderThanMs`.** It reclaims items that were claimed yet never acknowledged within the number of milliseconds given.

The Python names for these options are `auto_stop`, `drain`, `block_ms` and `reclaim_older_than_ms`. TypeScript uses `autoStop`, `drain`, `blockMs` and `reclaimOlderThanMs`.